**Q: `/ide` says `No available IDEs detected`, but VS Code is open right there. What am I missing?**

Having VS Code running isn't enough. The `/ide` command in the Claude Code CLI connects an external terminal session to the Claude Code VS Code extension, and this message calls for two checks:

1. **The extension:** confirm that the Claude Code VS Code extension is installed.
2. **The folder:** confirm that the folder where you ran `claude` is open in VS Code.

If VS Code has a different folder open, either open the right one there or run `claude` from the folder that VS Code shows. Then type `/ide` again and select VS Code. Alternatively, run `claude` in VS Code's integrated terminal, where the CLI connects automatically when the extension is installed.